A reviewer who finds a tool input or a tool result text entry cut at 10,000 bytes is seeing the default truncation in Claude Enterprise Compliance API session transcripts, which can be raised on request to roughly 1 MiB. Only the text of a file comes through, and it arrives by way of transcript tool calls. A placeholder standing in for other content indicates a local session, one that ran on a user's machine. Omission of that content is the behavior of remote sessions.